An infrastructure engineer at a property listings site expects to configure two separate things for her agent's sandbox pods: which container runtime starts them, and which machines they land on. She has begun drafting a script that edits each pod's spec as it appears.

Self-hosted Claude Managed Agents on Kubernetes handles both choices through one object. A Kubernetes RuntimeClass selects both the runtime and the nodes for sandbox pods. In the class for `runc`, the standard container runtime used when nodes can run neither gVisor nor Kata, `handler` names the runtime and `scheduling` picks the nodes:

```yaml
handler: runc
scheduling:
  nodeSelector:
    cma.anthropic.com/sandbox-node: "true"
```

This excerpt omits the toleration for the sandbox-node taint, which the full `scheduling` block also carries. She creates the class once, then names it under `runtimeClass` in the sandbox values file, `cma-values.yaml`.